Deciding whether to pursue a government contract raises questions of eligibility, vehicle access, how well the opportunity fits, who the incumbent is and which competitors are involved. A bid/no-bid recommendation, meaning advice on whether to bid, is one form that such an assessment takes, and pipelines of opportunities are part of the same work. In the GovTribe plugin listed in the Claude marketplace on claude.com, the skill meant for these tasks is `govtribe-capture-workflows`.